Three qualities make a compliance brief usable, and in Claude Cowork each comes from a phrase in the prompt. A brief that discusses products by name comes from "against our product descriptions and current policies." One that skips what the company already complies with and leads with new obligations comes from "what changed from the prior rule." Owner-ready tasks with deadlines come from "what we need to do and by when." The prompt also asks which provisions apply and why.